**Q: I sit through a lot of calls every week and honestly lose track of what I promised whom. If I hook Vylo up to Claude, can I just ask it what I still owe people?**

Yes. That is one of the uses Vylo's listing in the Claude marketplace names directly. Vylo records your meetings and writes English notes from them, and connecting it to Claude lets you ask about your own conversations in three ways the listing spells out: what was said, what you agreed to, and what you still owe someone. Among the tools the Vylo connection offers is one called `list_commitments`, alongside `get_call_summaries` and `get_transcript`.